# Decision guide: inspecting and changing configuration in the Claude Agent SDK for TypeScript

**You want to see which settings would take effect, without starting anything.** Call `resolveSettings()`. It was added as alpha in 0.2.136 and reports the effective merged settings without spawning the Claude CLI. For parity with CLI startup, it also reads MDM (mobile device management) sources: plist, HKLM and HKCU.

**You want to change the active agent in a session that is already running.** Use `applyFlagSettings()`. Version 0.3.161 made it apply `agent` changes live. Switching agents, or passing `null` to reset, takes effect on the next turn.

**You want to remove an override applied earlier.** Version 0.2.132 let `applyFlagSettings()` accept `null` on a top-level key, which clears that flag-settings override.

**You want to choose which Skills the main session loads.** Set the `skills` option, typed `string[] | 'all'`. It came in 0.2.120 to match the Python SDK. Avoid listing `'Skill'` in `allowedTools`, which 0.2.133 deprecated in favor of this option.

```ts
const options = { skills: 'all' };
```

**You want user- and machine-specific values out of the cacheable system-prompt block.** The relevant setting is `excludeDynamicSections`. Version 0.2.119 narrowed what it moves. Static auto-memory instructions stay in the cacheable system-prompt block, and only two things go to the first user message: the per-user memory directory path and the per-machine environment values.